Code with Claude San Francisco, held on May 6, 2026, included an opening keynote delivered by Anthropic staff: Ami Vora, Dianne Penn, Angela Jiang, Katelyn Lesse, Cat Wu and Boris Cherny. The program also had a session titled "A conversation with Dario Amodei & Daniela Amodei," for which the listed participants are Dario Amodei, Daniela Amodei and Ami Vora, all of Anthropic.